**A checkbox on a large scan: keeping Claude's aim sharp**

When Claude shrinks a big scan to fit the model's limits, a checkbox ends up only a few pixels wide and its reported position becomes less exact. One remedy is a model on the high-resolution tier, which accepts larger images. Neither that nor any other remedy removes the limits of Claude's spatial reasoning, so a visual check of some results should come before bulk processing. The other remedy sends just the area around the checkbox and shifts the answer by that area's top-left position, a technique known as cropping with an origin offset.